A systems administrator at a small school has been asked to hand a programmer "whatever Zoom needs" so that an unattended script can call Zoom's API. He has never registered an app with Zoom.

What he needs to create is a Server-to-Server OAuth app, the type that the Zoom plugin's Authentication Guide (in Anthropic's `knowledge-work-plugins` repository) recommends for backend services without user interaction. The guide gives four steps. He opens the Zoom App Marketplace at `https://marketplace.zoom.us/`, clicks Develop → Build App, selects Server-to-Server OAuth, and notes three credentials: the Account ID, the Client ID and the Client Secret. All three matter to the programmer, since the token request sends the Client ID and Client Secret in a Basic authorization header and the Account ID in the request body.